**Q: Writing my first MCP client. How do I find out what resources a server offers?**

Send a `resources/list` request. In the Model Context Protocol (MCP) 2026-07-28 specification, this is how clients discover the resources (context data such as files or database schemas) that are available:

```json
{
  "jsonrpc": "2.0",
  "id": 1,
  "method": "resources/list",
  "params": {
    "cursor": "optional-cursor-value"
  }
}
```

The operation supports pagination, so results can arrive in pages, and it also supports caching. The `cursor` value is optional, and the string shown is a placeholder. This example omits the `_meta` request metadata for brevity, but every real request MUST include the required `_meta` fields.